A QA team has an agent that clicks through a desktop point-of-sale application to test each release. It runs on Amazon Bedrock with Claude Opus 5.5 and declares the `computer_20251124` tool. After the team points it at Claude Opus 5.6, the request fails with a 400 error before any testing happens.

This is a breaking change in computer use, the feature that the agent relies on to operate the application. Claude Opus 5.5 accepts `computer_20251124` on Amazon Bedrock. Claude Opus 5.6 rejects that tool with a 400, and computer use on Amazon Bedrock with this model requires the toolset.

The migration has two parts. The team replaces the old tool with the `computer_toolset_20260801` toolset in its requests, and it also updates the agent loop to work with that toolset. Changing the model ID alone is not enough for an agent that still sends the older tool.